**I modeled `Encounter.class` the same way as `Observation.code`, with a `coding` array inside. That's how coded fields work in FHIR R4, isn't it?**

Not for this field. The fhir-developer skill in Anthropic's Claude for Healthcare plugin lists using a CodeableConcept for `Encounter.class` as a common mistake. In FHIR R4, `Encounter.class` takes a Coding directly, meaning `system` and `code` sit at the top level of the object:

```json
{"system": "http://terminology.hl7.org/CodeSystem/v3-ActCode", "code": "AMB"}
```

A CodeableConcept is the wrapped form, with the codings placed in a `coding` array. `Observation.code` and `Condition.code` use that shape:

```json
{"coding": [{"system": "http://loinc.org", "code": "8480-6"}], "text": "Systolic BP"}
```

Keep the wrapper on your Observation and Condition codes, and remove it from the Encounter's `class`.